**Three secrets, similar env var names, and I keep mixing them up. How do I tell the self-hosted Managed Agents credentials apart at a glance?**

Check the prefix first. Self-hosted sandboxes for Claude Managed Agents involve these values:

| Variable | What it looks like | What it is |
|---|---|---|
| `ANTHROPIC_ENVIRONMENT_KEY` | `sk-ant-oat01-...` | Key to one environment's work queue |
| `ANTHROPIC_WEBHOOK_SIGNING_KEY` | `whsec_...` | Key for verifying webhook signatures, used with webhook-driven wake |
| `ANTHROPIC_WORK_SECRET` | A per-session value | The `secret` that Anthropic issues on a claimed work item |

The third is identified by where it comes from. You generate the environment key in the Console, whereas the work secret arrives on the work item that your worker claims and applies to that one session. Keep the work secret out of images, shared volumes and logs.